**What is retained when Claude fetches a web page?**

*I'm just getting started with `web_fetch`. Who keeps data when Claude pulls a URL?*

The web fetch tool in the Claude Messages API is eligible for zero data retention (ZDR) but not for HIPAA readiness. Fetched content is returned in the API response. Website publishers might retain request data, such as fetched URLs and request metadata, under their own policies.

Version matters too. `web_fetch_20260209` and later are not eligible for Legacy ZDR or Enterprise Frontier Safeguards ZDR by default, because their dynamic filtering relies on code execution. This field on the tool turns dynamic filtering off:

```json
"allowed_callers": ["direct"]
```

Web fetch remains outside HIPAA eligibility with that setting.